Does your application depend on approvals, or does one of your agent's tools send a payment or run a deploy? A yes to either raises the stakes in a Claude Managed Agents session where the agent keeps working during its tool calls. Such sessions use async tools (beta, select models), and the time to work out how to use async tools safely is before you build, not afterward.